**Q: I maintain an MCP server that returns a full database schema, and Claude Code cuts the result short. Is my only option to split it into smaller calls?**

Splitting is not the only option. Claude Code 2.1.91 (April 2, 2026) added an override for MCP (Model Context Protocol) tool result persistence, set through this annotation:

```
_meta["anthropic/maxResultSizeChars"]
```

The annotation allowed larger results to pass through without truncation, and database schemas were the example given for it. The override had a ceiling of 500K, so it raises the limit without removing it. It also depends on the client version: people using your server need Claude Code 2.1.91 or later, since that is the release that introduced the annotation.